**`allowed_bots`**

`allowed_bots` is the Claude Code GitHub Action input that lists the bots permitted to trigger a run. On every event, the Action's human actor check rejects a bot that isn't on this list, which stops bots from triggering Claude in a loop. Scheduled runs are checked too. GitHub attributes them to a repository user, usually the one who last changed the workflow's `cron` schedule. When that user is a bot, it has to appear in `allowed_bots` or the run fails.